**We already use CopilotKit. Can a Claude Managed Agents app show charts in the conversation there, and how do threads connect to the agent?**

The CopilotKit (AG-UI) quickstart for Claude Managed Agents (beta) demonstrates both. It is a personal finance assistant in a CopilotKit chat, and its custom tools render interactive charts inline in the conversation.

The connection comes from the AG-UI adapter for Claude Managed Agents. That adapter maps each chat thread to a managed session, a running agent instance that executes the agent loop server-side, and it streams replies token by token. The complete application is under `managed-agents/copilot-kit-ag-ui` in the `anthropics/claude-quickstarts` GitHub repository.